**Our security policy says to swap API keys twice a year. How do we do that for the Claude Compliance API without the nightly Activity Feed job failing or starting over?**

Overlap the two keys. The sequence is the same for a Compliance Access Key (`sk-ant-api01-...`) and a Console Admin API key (`sk-ant-admin01-...`):

1. Create a new key with the same scopes as the old one.
2. Update the nightly job to use the new key.
3. Verify that the job succeeds with it.
4. Delete the old key.

Deletion comes last because it takes effect on the next request. The job won't need to start over, either: pagination cursors are scoped to the organization, not to the key, so a cursor saved before the rotation remains valid with the new key.